**Q: I declined a permission prompt while Claude Code was tending my pull request, and now I see `the watch had no next check-in set`. What does that mean?**

A watch is Claude's continuing work on a pull request after `/ship` or `/steward`, and Claude calls that work a check-in. This reason, or one containing `Claude's last turn`, means Claude finished a turn without scheduling the next check-in. Declining a permission prompt can cause that, and so can a turn that ends in an error. When the `Stopped watching` line says `Fix that first`, deal with the error printed above it. Then type the command the line gives to restart. Older versions phrase it differently: `the watch stalled` before v2.1.339, and `no next check-in was set` before v2.1.331.